**Running prompts on your own schedule with the TypeScript Agent SDK**

An application that fires prompts on a timetable of its own should tell Claude Code so, in order that each turn reaches the model as a scheduled task instead of as something a user just typed. From TypeScript Agent SDK v0.3.280 this takes two steps. The run's `SDKUserMessage` leaves out `isSynthetic` and carries this origin:

```typescript
origin: {
  kind: "task-notification",
  subkind: "scheduled-trigger",
  fireReason: "scheduled",
}
```

Before that message is sent, the session must have been started with `CLAUDE_CODE_HOST_SCHEDULED_RUN` set to `1` in `env`, in an environment free of `CLAUDECODE` and `CLAUDE_CODE_CHILD_SESSION`.